**Can I create a single Managed Agent from the `ant` CLI without setting up `ant apply`?**

*I just need one throwaway agent. Resource files and a lock file feel like overkill.*

Yes. `ant apply` syncs version-controlled resource files to the Claude API, but one-off provisioning can skip it. The `ant` CLI creates a Managed Agent directly with `ant beta:agents create <<'YAML'`, where the heredoc supplies the request body as YAML on stdin. Later changes go through `ant beta:agents update --agent-id ... --version N`.

The tradeoff is bookkeeping: you keep track of the resource IDs yourself. An agent made this way also cannot be adopted by `ant apply` afterwards, since a file describing it would create a second agent.